Sessions that call models on Google Cloud through the self-hosted Agent Proxy for Claude Code need only what those calls require, and running training jobs is more than that. Since `roles/aiplatform.user` includes the ability to run such jobs, leave it off the proxy's Google Cloud identity. Whichever project the calls go to, the grant to use is a custom role containing `aiplatform.endpoints.predict`.